Before summer, the developer of a campsite-availability checker writes tests for failure handling and can think of only one case: a page that never loads. The Claude API's browser use tool (`browser_toolset_20260801`) leaves execution to the application, and four more situations commonly call for a result with `is_error: true`:

- Claude asks for an address whose scheme the application refuses: `Error: Navigation refused. Only http and https URLs are allowed.`
- An element reference such as `ref_3` is stale or unknown on the current page.
- Claude calls a member tool that is disabled or was never implemented: `Error: javascript_exec is not enabled in this environment.`
- A call is skipped because an earlier one in the same turn failed: `Not executed: an earlier action in this turn failed.`

Each test should also confirm that the result echoes `"toolset_name": "browser"` and contains no `browser_state` block.